**Looking up the compartment ID as a Claude Enterprise admin**

For a Claude Enterprise admin editing the compartment condition of an AWS KMS customer-managed encryption key (CMEK) policy, there is a single ID to collect, since the organization has only one. The lookup happens in claude.ai. Open **Organization settings**, go to https://claude.ai/admin-settings/data-privacy-controls, which is the **Data and privacy** page, and take the compartment ID from the key listed in **Encryption keys**.